**Do plugin suggestions send my session details anywhere?**

Claude Code suggested a plugin from our company marketplace right after Claude read some of my files. Did it upload those paths to work that out?

No. The suggestion came from relevance signals, which are patterns in the plugin's marketplace entry that Claude Code tests against the current session, such as the working directory or files Claude has read. That matching runs locally on your machine and adds no network traffic. Claude Code also doesn't report which signals matched, or what their values were, to Anthropic or to the operator of the marketplace.